Company tear sheets, industry transaction summaries and earnings call previews are among the skills of a finance plugin that a partner, rather than Anthropic, built for Claude. The plugin places Capital IQ Pro in Claude's context. Anthropic's "Cowork and plugins for finance" announcement lists it among the partner-led offerings as the S&P Global plugin.